**Q: We push support tickets through the Claude API, each as its own fresh conversation with one long shared system prompt. Automatic caching covers that shared prompt, doesn't it?**

Not well. Automatic prompt caching only amortizes within a single conversation, and your tickets are many independent ones. Place an explicit breakpoint, meaning a `cache_control` marker, on the static system prefix so that every ticket can benefit from it. In a worked example in Anthropic's cookbook, one explicit breakpoint on the static system prefix roughly halved cost per task across a queue of independent tasks. Explicit breakpoints are also the right choice when the layers of your prefix change at different rates. Treat the cookbook's figure as a rough size, and measure the effect on your own queue.